Omar teaches an evening computer class at a community center and is writing a handout on letting Claude read an Outlook.com inbox. He likes to end each handout by pointing to the agreement that covers the service, and he isn't sure which Anthropic documents to name.

His handout describes Claude's Microsoft 365 connector used with a personal Microsoft account, such as an Outlook.com, Hotmail, Live, or MSN account. On the Free, Pro, Max, and Ultra plans, that connection falls under Anthropic's Consumer Terms of Service and Privacy Policy, so those are the two documents to cite.

They cover every student who follows the handout, because those four plans are the ones where a personal Microsoft account can be connected. The option isn't shown on Team and Enterprise plans.